A real estate firm wants a research agent that fetches property records and adjusts its next query to what each record reveals. The developer planned to build it on Managed Agents, but the firm accesses Claude through Claude Models on Google Cloud (Google managed).

The agent needs interleaved thinking, in which Claude reasons between tool calls. On that platform, support is listed for the Messages API alone, with no Managed Agents entry. The same is true of Microsoft Foundry (hosted on Anthropic) and Microsoft Foundry (hosted on Azure).

On any of those three, the listed route is the Messages API with a supported model such as Claude Sonnet 5.5, where interleaved thinking is on by default. Managed Agents entries do exist for the Claude API, Claude Platform on AWS and Claude Models on Google Cloud (Anthropic managed), and in Managed Agents the feature is always on.